**Q: If I set `permission_policy` to `always_ask` on a custom tool in the TypeScript Claude Agent SDK, is my callback guaranteed to see every call?**

Not in every permission mode. In the TypeScript SDK, setting a custom tool's `permission_policy` to `always_ask` means no allow rule approves its calls, not even an `allowedTools` entry. The permission mode still matters:

- In `dontAsk` mode, Claude Code denies those calls.
- In `auto`, `plan`, or `bypassPermissions` mode, Claude Code can approve them before your `canUseTool` approval callback runs.

Treat `always_ask` as protection against allow rules, and check which mode your agent runs in if the callback needs to review that tool's calls.